**Manufact (Claude marketplace plugin)**

Manufact is a plugin listed in the Claude marketplace at claude.com/marketplace/plugins/manufact. Its tagline is "Deploy and monitor MCP servers", where MCP stands for Model Context Protocol. The plugin lets users deploy, monitor and manage both MCP servers and MCP Apps. That work happens in Manufact, the cloud that shares the plugin's name and that the marketplace listing calls "the cloud built for MCP". The listing includes an "Add to Claude" link and names 18 tools.